**`quickdesign video generate --provider seedance` with multiple references**

`quickdesign video generate --provider seedance` is the QuickDesign skill's command for multi-reference video with Seedance 2.0 R2V (reference-to-video). The `--reference-image` flag is repeated once per photo, and the photos become `@Image1`, `@Image2` and `@Image3` in order. The skill's example also sets duration, aspect ratio, resolution, prompt and output file, and adds `--wait`.

```bash
quickdesign video generate \
  --provider seedance \
  --reference-image /path/to/banana-edit.png \
  --reference-image /path/to/product-side.jpg \
  --reference-image /path/to/product-top.jpg \
  --duration 12 \
  --aspect-ratio 9:16 --resolution 1080p \
  --prompt "@Image1 — UGC selfie. The held shoe matches @Image2 / @Image3 exactly. The woman speaks: \"...\"" \
  -o ./seg.mp4 --wait
```